Filtering out bots, measuring the impact of experiments and triaging anomalies accurately are among the Google Analytics 4 tasks that one Claude marketplace plugin says it covers for AI agents. The same listing also names ecommerce, AI referrals, UTM attribution and matched period comparisons. That plugin is GA4 Skills, an Anthropic-verified set of 11 skills by Surendran B.